**Q: I build MCP servers and want to know which client I'm testing against. What does Claude Code use to connect, and can I pick a different runtime?**

On v2.1.323 or later, Claude Code connects to Model Context Protocol (MCP) servers only through the v2 client runtime. That runtime is built on MCP TypeScript SDK 2.x and supports MCP protocol revision 2026-07-28.

Even `MCP_SDK_GENERATION=v1` doesn't select another runtime on those versions. It runs the v2 runtime in compatibility mode, with the earlier handshake and weaker sign-in checks. In that mode a sign-in can complete during an authorization server mix-up attack, and credentials can cross the network unencrypted, so remove the variable when your servers work without it.